**Self-Check Exercises: Evaluating Claude Ticket Routing in Python**

These exercises use an excerpt from a Python SDK function that tests a Claude ticket classifier on the Claude API. Claude's reply is expected to hold a one-sentence summary and an intent (category label), each in its own XML tags. The variable `summary_and_intent` holds the reply's text.

```python
usage = message.usage
if message.stop_reason == "refusal":
    return "", "", False, usage

# ... summary_and_intent is read from the response here ...
summary_match = re.search(
    r"<summary>(.*?)</summary>", summary_and_intent, re.DOTALL
)
summary = summary_match.group(1).strip() if summary_match else ""
```

**Exercise 1.** The text is `<summary> Customer asks where a parcel is. </summary><intent>Order Tracking</intent>`. What is `summary`?

*Answer:* `Customer asks where a parcel is.` The group captures what lies between the tags, and `.strip()` trims the spaces. Swapping in the pattern `<intent>(.*?)</intent>` extracts `Order Tracking`.

**Exercise 2.** The text omits the `<summary>` tags. What happens?

*Answer:* No match is found, and `summary` becomes an empty string.

**Exercise 3.** Claude declines test case 40 of 100. Does the run stop?

*Answer:* It continues. The refusal branch raises nothing and returns `False`, so the case is tallied as a wrong classification.

**Exercise 4.** Why does that branch include `usage`?

*Answer:* Some refusals are billed. `message.usage` reports the input and output tokens the call used, which are the basis for calculating cost.

**Exercise 5.** Which metrics does this function serve, and what does it need in order to run?

*Answer:* Anthropic's example evaluation measures accuracy and cost per classification, and it runs on test cases. Depending on which factors matter to the application, other axes might need assessment too.